An inventory assistant for a hardware store, running on Claude Opus 5.5, needs a nudge that applies to a single step: confirm the part number before reserving stock. The developer wants the nudge to expire, but erasing it from the history would cause prompt cache misses from that point.

The Claude API handles this with a turn-scoped system message. A mid-conversation system message is an entry in `messages` with `role: "system"`, used for operator instructions. Adding one field limits it to a single turn:

```json
{"role": "system", "content": "Confirm the part number before reserving stock.", "clear_at": "next_user_message"}
```

The request needs the beta `mid-conversation-system-clear-at-2026-08-21`. The field is available on the same models and platforms as mid-conversation system messages. Claude Opus 5.5 is among those models and Claude Sonnet 5 is not. The message is never removed: after its turn it remains in the transcript in a cleared state.